The "Putting It All Together" lesson in Claude Academy's AI Fluency for Creative Work course sets three learning goals. By its end, learners should be able to trace the full analytical flow from articulated practice to documented decisions, to assemble a personal AI use policy that reflects their specific practice, and to stress-test that policy against realistic situations.